Kenji writes fiction as a hobby and wants Claude to draft a story about someone discovering a hidden talent. He cares less about word count than about drama: the talent should cause tension, and the reveal should land.

Process steps suit this goal. They are specific steps listed in the prompt, and they make Claude think through options before generating the final response. For this story, a four-step version reads:

```
Write a short story about a character who discovers a hidden talent.

1. Brainstorm 3 talents that would create dramatic tension
2. Pick the most interesting talent
3. Outline a pivotal scene that reveals the talent
4. Brainstorm 3 supporting character types that could increase the impact of this discovery
```

Steps 1 and 2 have Claude generate candidates and then choose among them. Steps 3 and 4 plan the key scene and the cast around it.